If more of an asset was sold than acquired, its inventory drops under zero, and the usual explanation is that inflow transactions are missing. TRES Finance reports that condition as the financial issue type `negative_balance`. A different problem, a sub-transaction lacking any fiat price, harms the accuracy of cost basis and is fixable through a bulk fiat edit; its type string is `missing_fiat`. Both meanings are documented for Claude in tres-cost-basis, a skill in the TRES Finance plugin for Claude Code.